Mockups for an astronomy club's observation-log analyzer show three buttons: halt the job, halt one helper, and clear one helper away mid-job. The developer has to say which can be wired up.

The analyzer uses dynamic workflows in Claude Managed Agents (beta), where a workflow run executes an agent-written program across session threads. No event the client sends ends a run. The client also can't stop a run's thread by its ID, or archive one while the run is open, so the two per-helper buttons have to go.

The halt button can send a `user.message` asking the agent to stop its runs. A stopped run ends with this `result`:

```json
{"type": "stopped"}
```

Archiving the session can also end a run, although that request might return 400 while a run is open.